A senior accountant at a company with two subsidiaries keeps returning entries that arrive without backup, and the balances between the sister companies carry old unexplained items that nobody has sorted by type or age.

Two skills in Anthropic's Finance & Accounting plugin for Cowork and Claude Code address these problems. The `journal-entry-prep` skill covers journal entry preparation best practices, standard accrual types, supporting documentation requirements and review workflows, which speaks to the missing backup. The `reconciliation` skill covers methodology for three kinds of reconciliation: general ledger to subledger, bank, and intercompany. It also includes categorization and aging of reconciling items, meaning the differences are grouped by kind and by how long they have been open. His subsidiary balances fall under the intercompany case.